**Q: Any takeaway from the Virtual Claude Workshop, or just my own notes?**

There is a concrete takeaway. Each attendee leaves the Virtual Claude Workshop, the 1.5-hour session that Anthropic presents with Tenex, with a guide titled "Your First Week with Claude." The guide is personalized, and it is already saved by the time you walk out, so it's ready to open on Monday morning. Anthropic sums up the intent as "Leave with a plan, not a pile of notes," meaning that the guide is there to give you a plan to work from after the session ends.